**Q: The Zoom plugin's rest-api skill has both a reference file for Auto Dialer and an `examples/` folder. My understanding is that path names should come from the reference file rather than the examples. Correct?**

That's correct. In the Zoom plugin, a partner-built Claude plugin in the anthropics/knowledge-work-plugins repository, the file `references/auto-dialer.md` says to use it for endpoint discovery and inventory. It directs readers to the skill's `examples/` directory for orchestration patterns, and says explicitly that the examples are not the canonical source of path names.

So the two have separate jobs. To find which Zoom Auto Dialer endpoints exist and how their paths are spelled, consult the reference file, whose methods and paths are generated from the official Zoom API Hub `paths` object. For orchestration patterns, consult `examples/`.